Allo is a plugin listed on the Claude marketplace at claude.com/marketplace/plugins/allo. Its listing names three kinds of work that users can do directly from Claude: sending and receiving SMS, pulling call transcripts and recordings, and managing CRM contacts and deals. The short tagline on the page reads "Send SMS, pull transcripts, and manage CRM contacts."